**My understanding is that customer-owned storage moves all the Safety Case data out of Anthropic's systems. Correct?**

Not all of it. In Enterprise Frontier Safeguards (EFS, in beta), Anthropic keeps its own record of Safety Correspondence no matter where your Safety Cases are delivered, and that includes delivery to a bucket in your cloud account. Safety Correspondence means Safety Cases, Safety Notices, and your Safety Case Responses. Authorized Anthropic personnel can read that record.

The record has no prompts or responses in it. This matches the correspondence itself, which never contains them: a Safety Case is made of identifiers and details such as status, timestamps, and policy categories, plus references to the related Transcripts. Treat your bucket as one place where Safety Cases are kept, not the sole one.